# Design note: where plugin switches belong in our repository

This note records how our team places `enabledPlugins` entries, the Claude Code setting that turns plugins on or off by id.

## Team decisions go in the committed project file

`.claude/settings.json` reaches everyone who clones the repository. That makes it the place to keep a plugin synced from claude.ai, whose id has the form `<name>@synced`, out of this project's terminal sessions:

```json
{
  "enabledPlugins": {
    "<name>@synced": false
  }
}
```

Disabling individually doesn't apply to a plugin that the organization requires on claude.ai.

## Personal opt-outs go in the local file

A developer who doesn't want a project-enabled plugin sets its id to `false` in `.claude/settings.local.json`, which has higher precedence than the project file. Writing `false` in `~/.claude/settings.json` fails here, because user settings rank below project settings.

People who make that mistake will find the reason in the plugin's row in `/plugin` or `claude plugin list`: `Disabled in ~/.claude/settings.json but still loads — project settings enable it, which overrides your user setting`. The message identifies whichever higher source holds the `true`: `project`, `project, gitignored` for the local file, `cli flag`, or `managed`.

## Rejected: a shared directory passed with `--add-dir`

We considered keeping entries in the `.claude/settings.json` or `.claude/settings.local.json` of a common folder and adding it with `--add-dir`. Three properties ruled this out. Those entries apply to that session only. Every other settings source overrides them. They can also be skipped until each person saves trust for the directory, a check that requires Claude Code v2.1.319 or later, and answering the prompt that `--add-dir` shows doesn't save that trust.